Use `ant beta:sessions archive` on sessions you no longer need when all 10 workers of the self-hosted Claude Managed Agents Compose stack are taken. In the terminal where the `ant` CLI points at your server, press Ctrl+C to leave the chat, archive each unused session, and reconnect to the one that was waiting:

```bash
ant beta:sessions archive --session-id <session-id>
ant beta:sessions connect "$SESSION_ID"
```

`SESSION_ID` holds the waiting session's ID. Its tool call finishes when a worker takes the session.